**I figured the API quietly spins up a fresh sandbox when the container I reference has expired. Is that how it works?**

No, you have to request the new one yourself. Containers for Claude's code execution tool expire 30 days after creation, and an expired container can't be reused. A request that references it returns an error instead of restoring it.

To recover, send the same request again without the top-level `container` parameter. That request runs in a new container, and the response's `container` object gives you the new `id` to store for later requests. If your application saves container IDs, build in this fallback: on the error, drop the stale ID and retry without `container`.